**When the parent ID is positional and when it is a keyword**

Whether a parent ID is passed by position or by keyword in the Anthropic Python SDK's beta namespace depends on what the call targets. For a whole collection under a session or environment, the parent ID leads, as in `client.beta.environments.work.poll(environment_id)` and `client.beta.sessions.resources.list(session_id)`. For one thread, session resource or work item, that item's ID leads and `session_id` or `environment_id` is keyword-only. Two positional IDs therefore do not match a method like `client.beta.sessions.threads.retrieve`.

```python
# client: Anthropic Python SDK client
# Matches the signature
thread = client.beta.sessions.threads.retrieve(thread_id, session_id=session_id)
# Does not match: session_id is keyword-only
# client.beta.sessions.threads.retrieve(thread_id, session_id)
```